Ticking off a task in Claude Docs without the mouse works on a checklist line: Ctrl+Enter on Windows, or Cmd+Return on Mac, checks or unchecks that item. The checklist itself is created with Ctrl+Shift+9 (Cmd+Shift+9 on Mac). Bullets come from the neighboring digit, Ctrl+Shift+8 or Cmd+Shift+8, and numbered items come from Ctrl+Shift+7 or Cmd+Shift+7.